`roles/claude.viewer`, displayed as Claude Viewer, is a predefined IAM role for Claude Models on Google Cloud (Anthropic managed). It carries every `get` permission and every `list` permission on workspace resources, which are the read-only permissions. Two things it can't do are send messages and count tokens, because those need `messages.create` and `messages.countTokens`.